# A success status with the wrong body on the non-streaming retry

If the stream of a compaction summary breaks off midway, or fails in certain other ways, Claude Code repeats the summary request with the `stream` field set to `false`. In Claude Desktop on third-party (3P) behind an LLM gateway, that retry can come back with a success status and still be unusable, because the body is HTML, server-sent events, differently formatted JSON, or nothing at all rather than a Messages API response. The error for this outcome is `API returned an empty or malformed response`.